Approving the same read-only Bash commands and MCP tool calls again and again is something Claude Code can cut down on. A bundled skill looks through your transcripts, finds the read-only calls that come up often, and writes them as a prioritized allowlist into `.claude/settings.json` for the project. Run `/fewer-permission-prompts` in a session to start it.